New Look, the redesign of the chat panel and sessions list in the Claude Code extension for VS Code, gained more features in version 2.1.339 of the extension. Among them are commands to jump between a user's sessions and commands to jump between that user's earlier prompts, as Anthropic's changelog reported on December 7, 2026.